**The `Anthropic-Worker-ID` header**

`Anthropic-Worker-ID` is an optional string header on the Claude API's beta Poll for Work endpoint, `GET /v1/environments/{environment_id}/work/poll`, which long polls for work items in a self-hosted sandbox environment's queue. The header carries a unique identifier for the specific worker that is polling. It is used to track aggregated environment-level work metrics in Console. The endpoint itself is called automatically by the pre-built environment worker in the SDKs and CLI, and developers do not need to invoke it directly.